**How to send Claude only the requests under your token limit (Python)**

This procedure uses token counting in the Claude API to reject an oversized upload before it becomes a request. The example is an app that summarizes PDFs with Claude Opus 5.5.

1. Set the largest number of input tokens you will accept, for example `MAX_INPUT_TOKENS = 200_000`.
2. Build the `messages` for the summary request. Supply the PDF as base64 for the count, because token counting can't count a file that is sent by URL or by file ID. The real request is still allowed to refer to the file by URL or by file ID.
3. Call `client.messages.count_tokens()`. Pass it the `model` and `messages` of the planned request, and it returns the number of input tokens.
4. Compare `count.input_tokens` with your limit. Ask the user for a shorter file if the count is over the limit, and call `client.messages.create()` if it isn't.

```python
MAX_INPUT_TOKENS = 200_000  # your limit

# messages is the request to summarize the user's PDF
count = client.messages.count_tokens(model="claude-opus-5-5", messages=messages)

if count.input_tokens > MAX_INPUT_TOKENS:
    print("This file is too long. Try a shorter one.")
else:
    response = client.messages.create(
        model="claude-opus-5-5", max_tokens=4096, messages=messages
    )
```

Both calls name `claude-opus-5-5` on purpose. Claude models don't all split text into tokens the same way, so a count is right only for the model named in the `count_tokens()` call. The same PDF can come to a different number of tokens on a different model, which is why the model that counts should be the one that writes the summary.